**Q: Can Claude make an event page in RSVPify that carries my company's branding?**

Building a branded event page is one of the listed uses of the RSVPify connector, which links Claude to the RSVPify event operations platform. RSVPify's Claude marketplace listing gives this example prompt:

"Create a new event website for our Q1 leadership summit on March 12 in Chicago, brand-fetched from acme.com, with a two-question RSVP form."

In that request the branding is fetched from the company's web domain, acme.com. The same prompt supplies the event's name, date and city, and asks Claude to include an RSVP form with two questions along with the new event website.